A hand-written patch to Anthropic's PHP client library survives when the code is generated again, but it may cause merge conflicts with the changes that the generator makes. This matters because most of the library is generated code. The library is the Anthropic SDK for PHP, and its CONTRIBUTING.md in anthropics/anthropic-sdk-php states both the persistence of manual modifications and the risk of conflicts.